Access Transparency delivers its events on a timescale of business days. An `anthropic_access` event, recording a human view by Anthropic personnel, or a `cmek_preserve` event, recording content preservation, reaches the Claude Platform Compliance API feed within 2 business days of the action it describes. That delivery window makes the feed unsuitable as a real-time alerting channel.